The SAST Evaluation Tool is found in the `claudecode/evals` directory of anthropics/claude-code-security-review, a GitHub repository published by Anthropic. SAST stands for Static Application Security Testing. The repository holds the Claude Code Security Reviewer, a GitHub Action that uses Claude to analyze code changes for security vulnerabilities, and the SAST Evaluation Tool exists to evaluate that SAST tool on individual GitHub pull requests.